**How little a Claude Code plugin manifest needs**

One field is enough to make a Claude Code plugin's manifest work. Default directory discovery, meaning the scan of standard locations like `./commands/` and `./hooks/hooks.json`, finds the components when no custom paths are listed. The field that must be there is `name`, and the plugin-dev manifest reference shows this bare-minimum `plugin.json` under the heading "Minimal Plugin" as `{"name": "hello-world"}`.